A sales development rep has a list of target companies and little else. For each one he needs to know how big it is, whether it has raised money, whom to contact and what to say.

The Clay interactive connector in Claude handles that chain in one conversation. It lets him research companies, find contacts with email and phone info, and pull data such as company size and funding. He can then draft personalized outreach directly in the conversation. Anthropic announced Clay on January 26, 2026 as one of the interactive connectors, tools that open inside Claude through MCP Apps so that users can work with them without switching tabs. To begin, he goes to claude.ai/directory and connects apps under the "featured" section.